During code review of a directory site that compares AI developer tools, Farid notices an asterisk. A contributor has added an entry for the Claude Platform capability that ties answers to exact passages in supplied documents, and has marked both data handling cells with "*restrictions for Covered Models."

The capability is citations, used through the Messages API, and one of the two asterisks is misplaced. The HIPAA status of citations is simply Eligible. The Covered Models restriction is attached to the zero data retention status, which reads "Eligible (restrictions apply to Covered Models)." It is not attached to the HIPAA status.

Farid asks for the entry to be corrected as follows:

| Feature | Zero data retention | HIPAA |
| --- | --- | --- |
| Citations | Eligible (restrictions apply to Covered Models) | Eligible |

He also adds the applicable endpoint, `/v1/messages`, below the table.